The Idira Secure Workload Access (SWA) integration with Claude Workload Identity Federation has prerequisites on both sides. In SWA, which is the SPIFFE implementation in Idira Secrets Manager, you need a trust domain containing a node group that assigns your workload a SPIFFE ID. The SWA Agent must also be running on the host where the workload lives. In the Claude Console, you need permission to create three kinds of resource: service accounts, federation issuers, and federation rules.